**Tracing cost to a Slack channel or an agent session**

Spend that comes from Slack can be shown channel by channel by grouping on `slack_channel_id`, and narrowed to chosen channels with `slack_channel_ids[]`. Spend from Claude Managed Agents works in parallel: grouping on `session_id` separates sessions, and tagged `sesn_...` IDs passed in `session_ids[]` select them. Each filter list tops out at 100 entries. These parameters belong to `GET /v1/organizations/analytics/cost` in the Claude API, a beta endpoint that organizations with HIPAA readiness enabled cannot access.

```http
GET /v1/organizations/analytics/cost?starting_at=2026-09-01T00:00:00Z&slack_channel_ids[]=<channel-id>&group_by[]=slack_channel_id
anthropic-beta: analytics-usage-cost-2026-08-24
```